Asked to explain his trade-secrets case, a junior associate starts reciting the counts in the complaint. Claude, running setup for Anthropic's litigation-legal plugin from claude-for-legal, wants something else.

Part B of the firm-associate path in the `/cold-start-interview` skill asks for the theory of the case as a story. Its prompt reads: "Tell me our theory of the case. Not the complaint — the story. If you had to tell a jury why we win in two sentences, what are they?" Claude then captures our theory in a paragraph, the other side's theory in a paragraph, the pivot fact (the fact the case turns on), the key facts for us, the key facts against us that the lawyer is worried about, and the legal issue that matters most. The skill labels this part "this is everything" and allots it 3–4 minutes.